A data platform lead at a travel company wonders when AI agents will dependably hand work to other agents, and what she should prepare. Boston Consulting Group (BCG) made two predictions on this in Anthropic's 2026 State of AI Agents report. More agent-ready infrastructure will emerge, such as remote MCP (Model Context Protocol) servers, making broader ecosystems accessible to agents. The first reliable agent-to-agent workflows will appear in consumer contexts before enterprise deployment. BCG also said what this increased connectivity will require of companies. They will have to streamline and integrate their data, design their own agent ecosystems, and implement change programs spanning people, technology and AI. Data integration is the item on her desk, and BCG lists it alongside the other two.